**Q: We archived an old memory store a while back, and a teammate has another one in a different workspace. Could I run a dream on either of them?**

Neither works as things stand. A dream is the Claude API's asynchronous job that reads a memory store and past sessions and writes a reorganized store; you create it with the beta endpoint `POST /v1/dreams` (header `anthropic-beta: dreaming-2026-04-21`). The store it reads is named by `memory_store_id`, an ID of the form `memstore_...`, in the `memory_store` entry of `inputs`. Two conditions apply to that store: it has to be in the same workspace as the dream, and it must not be archived. The archived store fails the second condition, and your teammate's store fails the first for any dream created in your workspace.